The Claude's connectors tab is where an admin adds Asana to Claude Tag. The path is Organization settings > Claude Tag > Claude's connectors. From there, click **Add**, select **Asana**, fill in the connect form, and click **Connect** to save the connector. The first credential added for a service from this tab is on in every workspace and channel once saved, so any narrower reach has to be considered before clicking **Connect**.